**`disable-model-invocation: true`**

`disable-model-invocation: true` is a frontmatter setting in a Claude Code skill's `SKILL.md` file. It prevents Claude from invoking the skill on its own, and the user can still invoke the skill by its slash name. The setting suits workflows that have side effects or whose timing the user wants to control, such as `/commit`, `/deploy` or `/send-slack-message`.

```yaml
---
name: deploy
description: Deploy the application to production
disable-model-invocation: true
---
```